A freelance illustrator is about to join a design studio's project channel as a Slack guest. The studio's operations manager, Tomás, wants to know which setting decides how Claude acts once the outsider is present, and whether it affects only the guest.

In the beta Claude Tag API, that setting is described by `BetaClaudeTagGuestPolicy`. It sets what Claude does in a channel while a Slack guest is in it, and it applies to everyone in the channel, staff included. In a channel without Slack guests it changes nothing, so the studio's staff-only channels behave the same whichever policy they carry.

The policy is one of three types: `BetaClaudeTagGuestPolicyAllow`, `BetaClaudeTagGuestPolicyRestrict` or `BetaClaudeTagGuestPolicyChannelOnly`. More types can be added, so any script Tomás writes should cope with a type outside these three.